While wiring OAuth into a remote MCP server for a recipe-costing tool, Tomasz started drafting a metadata file that describes Claude as a client, assuming he would have to publish it on his own domain for customers who add the server by URL.

He can drop that file. When a customer adds a remote MCP server to Claude as a custom connector, the Client ID Metadata Document (CIMD) that Claude identifies itself with is hosted by Anthropic. Tomasz's job is on the authorization server side: supporting CIMD so that customers can connect without registering a client with him first. One condition applies. Claude normally uses CIMD only when the authorization server's metadata advertises both of the values Claude looks for, and otherwise it falls back to Dynamic Client Registration (DCR).